Two forms land on a freelance translator's desk on the same morning. One is a short workshop sign-up with clearly labeled boxes, and the other is a long client onboarding form whose fields have cryptic internal names. She wonders whether Claude handles both the same way. The `/pdf-viewer:fill-form` command in the PDF Viewer plugin, published in Anthropic's knowledge-work-plugins repository, offers two approaches.

The user-driven approach suits simple, well-labeled forms like the sign-up: the user is prompted for values before the viewer opens. The AI-assisted approach suits complex forms, forms with unnamed fields, or cases where Claude already has context for the values. In that approach Claude inspects the fields, infers or asks for values, fills them and shows screenshots for confirmation. The onboarding form fits the second approach.